**Q: I have a bunch of ideas for the ESP32 desk pet in anthropics/claude-desktop-buddy. I'm assuming the way to help is to send my changes upstream so everyone gets them. Is that what the maintainers want?**

No, they would prefer that you fork it. The CONTRIBUTING.md of Anthropic's GitHub repository anthropics/claude-desktop-buddy opens with the line "The best contribution is a fork." A fork is your own copy of the repository, which you can change freely.

The maintainers explain that they would rather you build the device you want than bend this one into it. The repository is a reference implementation, one worked example of a device that speaks the BLE (Bluetooth Low Energy) protocol in REFERENCE.md, and it is not actively maintained. Their advice is "Fork it and make it yours."